A team lead at a small brokerage is deciding whether his agents should let an AI assistant into their transaction system. His question is practical: which things can it do by itself, and which will it hold until an agent says yes? He is most concerned about documents going out to be signed.

With the Turbooffice plugin for Claude, the tools read and change the user's real estate deals in TurboOffice, and they can email the user's clients and teammates. Four actions wait for the user's approval:

- sending paper for signatures
- voiding paper that is out for signatures
- ending an offer
- recording a contract

The team lead can tell his agents that a signature request goes out only after they approve it, and that the tools are also able to edit deals and send email.